# Decision guide: model IDs, agent tags and early checks in the Claude Cookbooks

These choices come up when writing a notebook for anthropics/claude-cookbooks. The answers follow the repository's CONTRIBUTING.md.

**If you need a model for an example**, consider `claude-haiku-5-5`, which the document calls a good low-cost default. The other models it lists as current are `claude-opus-5-5`, `claude-sonnet-5-5` and `claude-fable-5-1`.

**If you are choosing between an alias and a dated model ID**, take the alias. Aliases are preferred for maintainability when available, and dated IDs are never to be used. Claude validates model usage automatically in pull request reviews.

**If you want that kind of feedback sooner**, run `/model-check` in Claude Code, which verifies that model usage is current. It is one of the repository's slash commands, whose definitions live in `.claude/commands/` for both local and CI (continuous integration) use. They are available automatically when you work in the repository with Claude Code, and they use the exact same validation logic as the CI pipeline, which lets you catch issues before pushing.

**If your notebook creates a Managed Agent** with `client.beta.agents.create`, take care over the `anthropic_cookbook` metadata value, which attributes the agent to its cookbook. The value is `claude-cookbooks/` followed by the notebook filename in kebab-case, using lowercase letters, digits and hyphens only. For `data_analyst_agent.ipynb`:

```python
metadata={"anthropic_cookbook": "claude-cookbooks/data-analyst-agent"}
```

No error appears when the shape is wrong. A value with underscores or capital letters is simply ignored for attribution.